The file `./out/model.xlsx` is where the finished financial model is written in Anthropic's Model Builder managed-agent template, part of anthropics/financial-services. Only one of the three leaf workers has the `Write` tool needed to create it. That worker also has `Read`, `Edit` and a sandboxed `Bash`, operates without any connectors, and is called `builder`.